Binder Gauntlet's developability reference, in Anthropic's anthropics/life-sciences repository, flags free cysteine (an odd Cys count or an unpaired Cys in the model) for scrambling and dimerisation, and Q or E at position 1 for pyro-Glu formation. Runs of 4 or more consecutive identical or same-charge residues, and SEG-style low complexity, are expression and non-specific binding flags. It also notes that the N-terminal Met is retained unless residue 2 is small (G, A, S, C, T, P, V), which affects the actual N-terminus of an E. coli product.